**I'm new to Claude Code's sandbox. Where do I say which websites and ports the commands are allowed to talk to, and what happens if I configure nothing?**

Network reach is configured in `sandbox.network`, an object in settings.json that controls the hosts, ports, and sockets available to sandboxed commands. Outbound traffic from the sandbox is routed through a proxy, and that proxy applies the lists you define. Sub-keys include `allowedDomains` for pre-allowed domains, `deniedDomains` for blocked ones, and `allowUnixSockets` for socket paths on macOS.

With no configuration, `sandbox.network` is unset. No domains are pre-allowed in that state, and your permission mode decides what happens to each new host that a command tries to reach.